Notice periods and written particulars are standard in EU offer letters, even though the exact requirements differ from one member state to another. Ending employment in the EU takes cause and notice, and it often involves works council consultation or collective redundancy procedures, so the US idea of at-will termination has no place there. That summary is how the hiring-review skill, in the employment-legal plugin of Anthropic's claude-for-legal repository, describes the EU.